Last week Owen pasted a long stack trace into Claude Code, and now he remembers only one error string from it. He also has trouble telling apart old sessions that began with a security check, since they were left without names.

Claude Code version 2.1.314 improved both areas. In prompt history, Ctrl+R now matches text inside collapsed `[Pasted text]` pills, the compact markers that stand for pasted content. Owen can press Ctrl+R, type the error string, and match the prompt even though the trace is collapsed.

The release also improved session auto-titles. A session that starts with a skill or a prompt-based command such as `/security-review` now gets a title from it instead of staying untitled. The next time Owen opens a session with `/security-review`, it gets a title from that command.